A hospital's employment counsel is reviewing a technician who worked 10 overtime hours at a regular rate of $20. One colleague says $300 is owed and another says $100.

Which is right depends on what was already paid. The wage-hour-qa skill in Anthropic's claude-for-legal employment-legal plugin, citing 29 C.F.R. §778.110(b), says an employee paid straight time for every hour, overtime hours included, but no premium, is owed only the half-time premium. An employee not paid for those hours at all is owed 1.5×.

```
OT premium owed = 0.5 × regular rate × OT hours    [if straight time already paid for OT hours]
                = 1.5 × regular rate × OT hours    [if OT hours were unpaid]
```

The first case gives $100 and the second $300. The skill tells Claude to state which pay posture it assumes before computing, and calls this the most common error in the computation.